# Capacity planning for a large Claude Managed Agents deployment

Consider a support platform that plans sessions with several agents, a few hundred skills (reusable resources of domain expertise) and 26 third-party credentials kept in vaults (the credential store). Four platform constraints shape the plan.

**Skills: 500 per session.** The count is taken once across all agents in the session, so there is no separate allowance for each agent. The planners total the skills for the session as a whole and compare that number with 500.

**Credentials: 20 per vault.** Twenty-six credentials do not fit in one vault, so the team divides them between two.

**Keys: unique among active credentials in a vault.** An MCP credential is keyed by `mcp_server_url`, and an environment-variable credential by `secret_name`. The team wanted staging and production keys both named `NOTION_API_KEY`. In a single vault, the second would be refused with a 409, so the two belong in different vaults or need different names.

**Attachment: at session creation only.** The `vault_ids` field is accepted when a session is created. A session update that sets it is rejected, since that operation is not yet supported. The application therefore has to know which vaults a session needs before it starts the session, and cannot add one partway through.

One more condition affects where the agents run. Credentials of type `environment_variable` require Anthropic-managed egress and are unavailable with self-hosted sandboxes. Any agent that the team moves to a self-hosted sandbox cannot use the environment-variable credentials among those 26.